To confirm what was received from a prospect and reviewed, Claude for Financial Advisors, an Anthropic plugin for Claude Cowork, uses a document in three parts: Accounts in Scope, Holdings Snapshot and Total Assets Under Review. Above them sit the prepared date and the name of the advisor, under the heading "[Prospect Name] — What We Reviewed". That layout is the prospect summary template, which belongs to the plugin's prospect-intake skill and lives at `skills/prospect-intake/templates/prospect-summary-template.md`.